Split metadata's last step is getting Claude to read the two edited documents: the authorization server's metadata and the MCP server's `/.well-known/oauth-protected-resource`. In this Claude Enterprise method for OAuth through an MCP tunnel, the documents list tunnel hostnames for Claude. An existing connector that doesn't use **Tunnel OAuth configuration**, the connector setting that holds OAuth URLs, needs only a 5-minute wait, after which Claude reads the metadata again at the next sign-in. When the MCP server has no connector yet, ask an Owner to add one with that setting off.